Sales staff at a furniture retailer love their in-chat orders table when they look up a single customer. The moment someone asks for all orders this year, the table breaks. Their developer wonders why the same code fails only on broad requests. The payload-budgeting reference of the `build-mcp-app` skill, in the mcp-server-dev plugin of anthropics/claude-plugins-official, lists this pattern: an MCP app that works for one query but breaks for "all of X" has likely crossed the host's size cap through row count × column count. Each added row carries every column, so a wide, long result grows past the limit, roughly 150,000 characters on claude.ai and Claude Desktop. The host then replaces the JSON with a file-pointer string that the widget cannot parse.